**`"resultType": "complete"` in the MCP ephemeral workflow**

`"resultType": "complete"` marks a result that holds the final content of a request. In the ephemeral workflow of Model Context Protocol SEP-2322 (Multi Round-Trip Requests, created 2026-02-03), which serves tools with no server-side state, the server sends it once the retried tool call supplies all the needed input. The response carries the retry's JSON-RPC id, a `content` array and `"isError": false`. The SEP is Final and describes the accepted design, so check the current specification for binding requirements.

```json
{
  "jsonrpc": "2.0",
  "id": 3,
  "result": {
    "resultType": "complete",
    "content": [
      {
        "type": "text",
        "text": "Current weather in New York:\nTemperature: 72°F\nConditions: Partly cloudy"
      }
    ],
    "isError": false
  }
}
```